**Can the user activity list be sorted by something other than email?**

*I'd like to rank people by Claude Code commits rather than scroll through an alphabetical list.*

Set `order_by`. On List User Activity (`GET /v1/organizations/analytics/users`, Claude Enterprise plan, `read:analytics` scope) it picks the sort field, with `email_address` as the default.

```
GET /v1/organizations/analytics/users?date=2026-02-10&order_by=claude_code_metrics.core_metrics.commit_count
```

Other accepted values include `web_search_count`, `last_activity_date` (only with `starting_date`), and selected metrics under `chat_metrics`, `chat_cowork_unified_metrics`, `claude_code_metrics.core_metrics`, `cowork_metrics`, `design_metrics` and `office_metrics` (excel, outlook, powerpoint, word). `chat_metrics.message_count` and `office_metrics.word.message_count` are two examples. Only some of the response's fields are sortable, and an unsupported value returns 400.